Programmatic tool calling lets Claude call your tools from code in a code execution container. It is available through the Messages API on four platforms: the Claude API, Claude Platform on AWS, Claude Models on Google Cloud (Anthropic managed), and Microsoft Foundry (hosted on Anthropic). Its status is stable on each of them. The supported model lists are not identical, so check the model as well as the platform.